### Mystery CA on our MCP tunnel

*During an audit of our Claude Enterprise MCP tunnel we found a certificate authority nobody remembers adding. Probably a leftover from an old test. Ignore it?*

"Probably" doesn't settle it. Check the CA (certificate authority) fingerprint of each install of the tunnel stack, and ask whether anyone can account for that CA. If you've checked every install's fingerprint and still nobody can account for it, the tunnel gets the compromise response, which shuts it down and replaces it.

The same rule covers tokens. After the fingerprint checks, a token on the tunnel that nobody can account for also calls for the compromise response, even with no known leak.